A dashboard meant to show both classic projects and those from the new projects experience needs more than one call to the Claude Enterprise Analytics API. The classic project usage endpoint leaves the newer kind out. On November 30, 2026, daily usage for the new experience, which was in beta for Claude Enterprise organizations, became available through `GET /v1/organizations/analytics/projects`.